Sailors get a morning weather briefing from a small app that calls Claude. Its developer keeps eval results in a home-made folder layout and is writing a converter so they appear in a hillclimb report. Unsure what each experiment's entry must contain, she has been padding it with empty strings and dummy objects.

None of that padding is needed. In the hillclimb/v2 `state.json` schema, each experiment is a `Variant`, and its one required field is the string `id`, for example `"baseline"` or `"v1"`. Everything else may be left out: `label`, `description`, `target`, `change_rationale`, `diffs`, `model`, `suspicious`, `errors`, `metrics` and `paired`. The renderer that builds `report.html` shows the fields that are present and hides those that are absent, so this is a valid list:

```json
{
  "variants": [
    { "id": "baseline" },
    { "id": "v1", "label": "Wind first" }
  ]
}
```